**Reading, changing, or removing an existing agent session**

A developer who already has a Claude Managed Agents session may need to look it up, see it among other sessions, change it, archive it, or delete it. Those needs are covered by the session operations of Managed Agents. They are available, in beta everywhere, on Claude Models on Google Cloud (Anthropic managed), Claude Platform on AWS, Amazon Bedrock, and the Claude API. The beta header for the feature is `managed-agents-2026-04-01`.